**I administer our Claude Console organization. What breaks for agents if I disable web search there?**

The `web_search` calls fail, but the sessions don't. Your settings on the Capabilities page of the Claude Console (platform.claude.com/settings/capabilities) apply to Claude Managed Agents sessions. Once web search is disabled there, a `web_search` call returns an error result to the agent, and the session continues.

Web fetch behaves the same way. If you turn it off on that page, `web_fetch` calls come back to the agent as error results while the session keeps running. A live session is therefore no evidence that its web tools are working. Managed Agents uses the beta header `managed-agents-2026-04-01`.